**Which type do I instantiate to override one built-in agent tool?**

If you want to change the settings of a single built-in tool, say `edit`, and your SDK works with typed values rather than plain dictionaries or hashes, use the member type that belongs to that tool. Claude Managed Agents (beta) models toolset entries per tool: each built-in tool contributes one member to a union, and members are told apart by `type` (`Type` in C# and Go). The list you add the entry to is declared with that union as its element type. It is the toolset's `configs` array, named `Configs` in C# and Go.